**I'm writing one config object for all my Zoom RTMS streams. Screen share is basically video, so I assume its settings go inside the `video` block. Right?**

No, screen share gets its own block, and the key is `deskshare`. In the RTMS reference of the partner-built Zoom plugin (part of Anthropic's knowledge-work-plugins repository), the complete media configuration is a single object named `mediaParams` with five keys, one for each media type: `audio`, `video`, `deskshare`, `transcript` and `chat`. The two visual streams sit side by side, as this excerpt shows:

```javascript
video: {
  codec: 7,         // H.264
  resolution: 2,    // HD 720p
  fps: 25,
  data_opt: 3       // Single active speaker
},
deskshare: {
  codec: 5,         // JPG
  resolution: 2,    // HD
  fps: 1
},
```

Watch the naming: the configuration key is `deskshare`, while the event that delivers screen share frames is called `sharescreen`.